**Q: Where do the threads in a Claude Code project actually run? Cloud or my laptop?**

In the cloud, unless you allow otherwise. Each thread in a Claude Code project (public beta) is a cloud session, and cloud threads keep going after you close your laptop. The exception is when you let Claude run a thread on your own machine. The project does that through Remote Control, the feature that links claude.ai to a Claude Code session running on your computer. Location doesn't change who is in charge of it: whether a thread runs in the cloud or locally, Claude is the one that starts it and tracks it, so you don't have to.